**Briefing: The Claude Tag guide for startups**

Anthropic published "The Claude Tag guide for startups" on November 13, 2026. Its authors, Michael Segner and Jacqueline Wibowo, spoke with eight high-growth startups to help answer a question that startup teams new to Claude Tag often ask: "which channels should I add Claude to first?"

**The product.** A team uses Claude Tag by adding @Claude to a Slack channel where its context lives, adding connectors, and then assigning and steering tasks together. The guide argues that this suits startups in many ways, since they frequently move at a fast pace with lean teams whose members wear many hats.

**The participants.** Kikoff, NavigateAI, Campfire, Flagler Health, Moritz, Orderful, Valence and Descript contributed. The guide compared them across five use cases: on call, thread to PR (pull request), company brain, self-serve data and routine reporting. Adoption differed, with some companies adding Claude to nearly every channel and others going deep on one or two use cases.

**The common finding.** According to the guide, everyone interviewed described an "aha!" moment, when a Claude Tag conversation lasting minutes replaced days of work or uncovered insights that would otherwise have remained hidden.

**Headline results reported from these startups:**

- 21 minutes from Slack mention to open PR
- 134 pull requests merged from Slack threads
- 5 minutes for the daily end-of-shift update, down from 1 hour
- Under 1 hour from client ask to no-code solution
- 2 days from Slack question to production
- Recurring reporting prep reduced from days to hours